**Picking up a specific session or the latest one from external storage**

An agent built on the Claude Agent SDK can load an earlier conversation from a `SessionStore`, the adapter that keeps transcripts in your own backend. The lookup happens before the subprocess starts. To get one particular session, pass its ID through `resume`. To get whichever session is newest in the store, use `continue: true` in TypeScript or `continue_conversation=True` in Python.

```typescript
// By ID
options: { sessionStore: store, resume: "previous-session-id" }

// Newest session in the store
options: { sessionStore: store, continue: true }
```